A music teacher runs lessons through a browser app built on the Zoom Video SDK for Web. When she shows a student a recording playing in another tab, the student sees the picture but hears nothing. Her developer needs the sound to travel with the picture.

The screen-share guide in the partner-built Zoom plugin (in the anthropics/knowledge-work-plugins repository) covers this with the `audio` option of `startShareScreen`. Setting it to `true` shares system or tab audio along with the screen:

```javascript
const stream = client.getMediaStream();
await stream.startShareScreen(canvas, {
  audio: true,
});
```

Here `canvas` is the element that renders the local preview of the share. One condition applies: browsers require a user gesture before audio can be shared. The call therefore belongs behind a user interaction, such as the teacher clicking a share button.